**How the LLM judge graded in the Claude Cookbook RAG guide**

The LLM judge in the end-to-end evaluation of the Claude Cookbook guide "Retrieval augmented generation" (RAG, July 2, 2024) was Claude 3.5 Sonnet, and it graded on substance rather than wording. It compared each Generated Answer with a reference Correct Answer. Different phrasing was marked correct, and so was extra detail that did not contradict the reference. Omitting a critical piece of information or contradicting the reference was marked incorrect.